# Planning memo: how much to count on prompt caching in a batch estimate

**Job:** Generate answers to several thousand questions about one product manual, using Claude Opus 5.6 through the Message Batches API.

**Two discounts apply.** Batching cuts costs by 50 percent. Prompt caching, which reuses content marked with `cache_control` across requests, is supported in batches, and its discount can stack with the batch discount. Caching may also shorten processing time.

**The cache saving is uncertain.** Batch requests are processed asynchronously and concurrently, so cache hits are best-effort. Typical hit rates fall between 30 percent and 98 percent, depending on traffic patterns. The estimate should therefore be a range, with a low case near 30 percent and a high case near 98 percent.

**Three measures raise the odds of a hit:**

1. Every request in the batch carries an identical `cache_control` block.
2. Requests arrive in a steady stream, so cache entries don't lapse after their 5-minute lifetime.
3. Requests share as much cached content as possible.

**Proposed Python SDK request shape.** The `system` list is built once and reused, and only the user message varies.

```python
import anthropic
from anthropic.types.message_create_params import MessageCreateParamsNonStreaming
from anthropic.types.messages.batch_create_params import Request

client = anthropic.Anthropic()

shared_system = [
    {"type": "text", "text": "You answer questions about this product manual.\n"},
    {
        "type": "text",
        "text": "<the entire product manual>",
        "cache_control": {"type": "ephemeral"},
    },
]
questions = ["How is the filter replaced?", "What does the red light mean?"]

message_batch = client.messages.batches.create(
    requests=[
        Request(
            custom_id=f"question-{i}",
            params=MessageCreateParamsNonStreaming(
                model="claude-opus-5-6",
                max_tokens=1024,
                system=shared_system,
                messages=[{"role": "user", "content": q}],
            ),
        )
        for i, q in enumerate(questions)
    ]
)
```